An Owner whose AI security server stopped receiving files for a verdict, with no warning on the Inference hooks settings page, should ask whether the Claude Enterprise organization changed plans. Beta file checks are dropped when an organization moves to a HIPAA-ready Enterprise plan. Organizations on that plan, and a few other types, don't see the file settings at all. They also have to leave **Check prompts and tool calls** on, which is the switch that sends prompts to the server.